To have Python or Bash code actually run during a Claude API request, inside a sandboxed container, a developer reaches for the Claude Platform code execution tool. The sandboxed container is the environment where both the Python code and the Bash code are executed. A short Python script and a Bash command are therefore covered by the same feature, code execution.